`/claude-api cost-optimize`, a Claude API skill command for Claude Code, produced cache breakpoints that cut cost per task on tau2-bench retail, and the pass rate slipped by less than the spread of identical runs. Anthropic also ran two searches there, all on earlier models. Starting from Claude Opus 5, one reached Claude Sonnet 5 at `low` effort, 61% cheaper within 2 points, barely inside the preset band and below the search's stricter floor. Effort and model changes made the savings; prompt edits brought no durable gain. The other, begun from the lower-cost model at default effort, kept nothing.